How large is the model, how complex is the prompt, and what infrastructure supports the model and the point of interaction? Each of these can influence how long a Claude request takes, and they are examples among various factors, not a complete list. The duration they affect, covering the processing of the prompt and the generation of the output, is known as latency.